**Worked example: tidying up a transaction with the Pliant connector for Claude**

Consider an employee whose company uses Pliant, the corporate card and spend management platform, and who has added the Pliant connector to Claude. One card purchase covered two projects and still needs sorting out.

1. **Find the purchase.** The employee asks Claude to look through recent transactions. The connector's Spending features cover transactions, account activity and trends. Pliant's listing states that Claude reaches only the data allowed by the employee's Pliant role.

2. **Locate the receipt.** The Receipts features let the employee find receipts, and also retrieve the address of their Pliant receipt inbox. The tool list includes `attach_receipt`.

3. **Work on the transaction.** The connector supports four actions here: commenting, categorizing, assigning and splitting. The employee asks for the purchase to be split and categorized, then adds a comment explaining why. `code_transaction` is among the listed tools.

4. **Check the accounting data.** Suppliers, projects, categories and VAT rates can all be maintained through the connector. Related tools include `create_accounting_dimension` and `delete_accounting_dimension`. For custom fields, the list has `create_custom_field`, `create_custom_field_option`, `deactivate_custom_field`, `deactivate_custom_field_option`, `delete_custom_field` and `delete_custom_field_option`.

5. **Approve the edits.** According to the listing's security statement, changes require the user's approval, so each edit above is subject to the employee's consent.